**Q: My agent kicked off a long deploy and now my user wants a status update, maybe a cancel. Am I locked out until it finishes?**

You aren't locked out if the session uses async tools in Claude Managed Agents. While the agent's scripts and tool calls are still open, your client has four kinds of action available: it can send the agent a message, get a report from it, end work early, or reconnect to the session. A deploy that has run for 10 minutes can therefore be asked about and then cancelled.

Async tools belong to Managed Agents, which is in beta and uses the beta header `managed-agents-2026-04-01`. You need a session and a client that answers the session's tool calls.